A procurement officer at a financial services firm has a request from the sales team for a search tool that answers questions from meetings and documents inside Claude. Her company already has a commitment with Anthropic, and she wants to know whether this purchase must be funded separately.

The tool, Zoom Agentic Search, is available through the Claude Marketplace. Organizations that have an existing Anthropic commitment can apply it to buying Zoom Agentic Search, so her firm can put its commitment toward it. The Marketplace listing has a "Request to buy" option and invites organizations to contact the team to find the right path for them, which gives her two concrete places to start.